**Q: The Wolfram Alpha responses are really long. If I hand them to Claude as tool results, will my users end up reading all of that?**

They didn't in the examples from the Claude Cookbook recipe "Using the Wolfram Alpha LLM API as a tool with Claude" (April 3, 2024), which uses the Anthropic Python SDK and sets the model to `claude-haiku-5-5`. There, Claude read the text returned by the `wolfram_alpha` tool and condensed it into a short natural-language answer.

The square root query shows this clearly. Wolfram Alpha returned the result 42, a number line image, both second roots of 1764 (42 and -42), and a plot of the roots in the complex plane. Claude's final response was one sentence: "So the square root of 1764 is 42."